**Which customer-managed keys does the Workspace Policy list?**

Under the `required_specific` key rule, a Workspace that retains inference data has to use a listed customer-managed key or one bound to its user profile. The listed keys cover only those with no user-profile binding, and the Claude Compliance API reports them as an ordered set of tagged IDs. To read them, fetch an `org_workspace_policy_updated` activity from `GET /v1/compliance/activities`, confirm that the `type` of `external_key` is `required_specific`, and look at its `external_key_ids` array.